`emit_only=True` is an option on the `@server.event` decorator in the example Python server SDK of SEP-3415, the MCP Events Extension (Final, created 2026-10-05, non-normative SDK guidance). It declares an event type that has no check function, meaning no function that looks for changes since a cursor. The handler for the upstream source calls `server.emit()` once per upstream event, and the SDK answers poll requests from its ring buffer.

```python
@server.event(
    name="incident.created",
    description="Fires when a new PagerDuty incident is created",
    emit_only=True,
    input_schema={ ... },
    payload_schema={ ... },
)
class IncidentCreated:
    pass

async def on_pagerduty_webhook(payload):
    server.emit(Event(name="incident.created", data={...}))
```